**Many companies, one server**

Nadia, a security engineer, learns that the Microsoft 365 connector for Claude serves many organizations. She asks what stops a user at another company from reaching her company's SharePoint files.

For work or school accounts, the connector isolates tenants, where a tenant is one organization's Microsoft Entra ID environment. The server uses the `common` tenant configuration, so it accepts tokens from any Microsoft Entra ID tenant. Each user's token contains the organization's tenant ID in the `tid` claim, and that claim is validated. Graph API tokens obtained through the On-Behalf-Of (OBO) exchange are automatically scoped to the user and their tenant.

Cross-tenant token access is also prevented cryptographically by the design of Microsoft Graph's OAuth 2.0 implementation. A token for a user elsewhere is therefore scoped to that user and tenant, not to Nadia's.